**Getting Claude to act in your own calendar or inbox from a team channel**

A request such as `@Claude add Thursday's launch review to my calendar`, posted in a team channel, needs access to your own calendar. Claude can carry it out by drawing on tools you configured in your Claude account, for instance a calendar, an inbox, or an issue tracker, provided the capability is available to your organization. All channel members can see what Claude posts back. In Claude Tag, these tools are your personal connectors.